**Decision guide: passing the prospective-only gate in worker-classification**

The worker-classification skill, part of the employment-legal plugin in Anthropic's claude-for-legal repository, analyzes worker engagements that have not yet begun. Ahead of its Step 1 intake questions it has a hard gate, and the path through that gate depends on three answers.

**Has the work already started?** The skill tells Claude to ask this first. If the answer is no, Claude moves on to load context. If the engagement exists in any form and for any length of time, Claude is to stop, output the "Out of scope — existing arrangement" block and wait.

**Is the real question about work already performed?** In that case the skill recommends escalating according to the escalation table in the user's configuration, and it notes that retroactive classification typically routes to the general counsel (GC) plus outside employment counsel. It says that such analysis should be privileged, attorney-led and coupled with a remediation plan, and likely reviewed by outside counsel because of the dollar and enforcement exposure.

**Is the goal forward-looking planning, with a separate plan for remediation?** This is the only situation for which the override is intended. The user must say "proceed anyway" or give an equivalent explicit instruction. A hesitant "I guess" does not count, and Claude is told to prompt again.

An override has two consequences. Every output of the skill for that session is to begin with a "SCOPE MISMATCH — OUT-OF-SCOPE USE" banner, which states that the output is not a remediation plan, does not scope existing back-pay, penalty or payroll-tax exposure, and does not substitute for a reclassification-risk assessment. In addition, the consequential-action gate requires an attorney's yes before the analysis is treated as reliable.